The talent partner at an investment firm is reviewing a manufacturer with a long-serving workforce and an old factory site. She needs to know what to check about the employees and what to check about the land. The `dd-checklist` skill in the private-equity vertical plugin of Anthropic's anthropics/financial-services repository treats these as two separate workstreams.

HR / People due diligence has six items: org chart and headcount trends, compensation benchmarking, benefits and pension obligations, key employee retention risk, culture assessment, and union/labor agreements.

Environmental / ESG diligence, where ESG stands for environmental, social and governance, is included where applicable rather than on every deal. It has three items: environmental liabilities, regulatory compliance history, and ESG risks and opportunities. Her questions about the workforce fall in the first list, and her questions about the site fall in the second.